**EnterWorktree and `WorktreeCreate` hook paths**

EnterWorktree in Claude Code checks the path that a `WorktreeCreate` hook prints. As of Claude Code 2.1.325 (November 13, 2026), it was changed to refuse a path that goes through a symlink inside the project. A hook whose output passes through such a link should be changed to print the real path instead.